A home-brewing assistant lets its tests and its production code supply different ways of sending HTTP, and the factory function's parameter is annotated with a type imported from the Claude SDK package. With the `anthropic` Python SDK 1.x installed, that name can no longer be found.

The SDK stopped re-exporting its transport types in 1.x. `anthropic.Transport` is gone, and so is `AsyncTransport` from `anthropic._types`. The replacements come from `httpx2`, the HTTP library underneath 1.x: `httpx2.BaseTransport` for synchronous code and `httpx2.AsyncBaseTransport` for asynchronous code.

```python
import httpx2
from anthropic import Anthropic, DefaultHttpxClient

def make_client(transport: httpx2.BaseTransport) -> Anthropic:
    return Anthropic(http_client=DefaultHttpxClient(transport=transport))
```

Because the module now imports `httpx2` directly, the project should also declare it as a dependency, for example `httpx2>=2.0`.